Everyone at Amara's design agency already has a Google Workspace account. She administers their computers, dislikes copying secret files onto laptops, and wants to see which person made which model call. In Claude Desktop on 3P, deployed with Google Cloud's Agent Platform (formerly Vertex AI), the matching approach is in-app Google sign-in, configured with the `inferenceVertexOAuth*` keys.

It is meant for users who have Google Workspace or Cloud Identity accounts. Each designer signs in with their own Google account inside the app. There is no per-device prerequisite, so Amara has no key file or helper program to install, and every user has their own identity in Cloud Audit Logs.

One setting deserves a check beforehand. If the organization enforces a Google Cloud session length of a few hours or less, users are prompted to sign in again each time the stored refresh token expires.